An online retailer generates product descriptions at high volume on Claude Opus 5.5 through the Claude API, with custom rate limits in place. The developer wants to move all traffic to Claude Opus 5.6 in one deploy and asks whether the newer model gets those limits.

It does. On the Claude API, Claude Opus 5.6 shares its rate limits with Claude Opus 5.5, and the sharing includes any custom limits. The retailer's custom limits therefore cover requests to `claude-opus-5-6` along with those to `claude-opus-5-5`.

One limit is separate: Claude Opus 5.6 has its own ramp limit. For that reason heavy traffic should move over gradually. The retailer can replace the single cutover with stages, sending a share of the description jobs to `claude-opus-5-6` first and raising that share over time while the rest stay on `claude-opus-5-5`.